**Q: Building a hotel backend on Claude Commerce Agents. I'm thinking nightly rates for searched dates shouldn't be modeled as variants. Agree?**

Agreed. In Anthropic's anthropics/commerce-agents repository, a price or availability computed per request is not a variant, meaning a record with fixed option values under a family product. That covers a nightly rate for searched dates, a fare for a party size, and a seat. The request's dimensions arrive as search filters, and the record you return is a quote for that context. The travel example prices its stays this way. Room types can be different: a booking engine whose room types are stocked and priced apart may still list them as variants of a property.